Talk to your account team or Anthropic support first: that is the step for a government agency before beginning one particular part of applying for Enterprise Frontier Safeguards, Anthropic's beta program. The part in question is the business check, which the Verification Portal, Anthropic's site for applying to programs, might request. If it appears for your agency, hold off on starting it until you've asked.